On-call setups limit what the Claude Tag API (beta, Claude Enterprise organizations only) can do with Bundles, the named sets of access such as connectors, repositories, and credentials that Claude uses in Slack. The Bundle that belongs to an on-call setup can't be attached or detached through the API. A second limit applies to places: where that setup manages a Slack channel or workspace, the API can't change Bundle attachments there, whichever Bundle is involved.